**Signs that an application needs a router**

Four questions help in choosing a structure for an application built on Claude. Do the incoming requests fall into distinctly different types? Does each type need to be processed in its own way? Is quality more important than keeping the system simple? Can the requests be clearly divided into 3-10 meaningful categories? When the answers are yes, the application matches the conditions under which categorizing input and directing it to specialized pipelines works best, so a routing workflow is a good fit.